Two groups share a floor at an infectious disease institute. One looks for molecules that kill resistant bacteria, and the other decides which proteins are worth pursuing for a vaccine. Their lab manager asks whether a single addition to Claude could serve both.

The EDEN by Basecamp Research connector covers both lines of work, because it gives Claude access to two capabilities of EDEN, Basecamp Research's biological foundation model. The first is antibiotic design, called EDEN-AMP, which suits the group seeking new antibacterial molecules. The second is vaccine target prioritisation, called EDEN-Immunogenicity, which suits the vaccine group.

The manager should tell both teams that the two capabilities are for research use only.